`desired_state` holds the recommended value of a control in claude.ai Security posture, and `current_value` holds the value the organization has now. On an automatic control, a check compares the two, and that comparison decides the result unless an attestation (a person's recorded statement about the control) is in effect. An information-only control has no recommended value at all. That absence is the reason Security posture reports such a control without rating it.